**What value should go in `limit` to pull as many Compliance API activities as possible per call?**

Use `limit=5000`. A page of the Claude Compliance API Activity Feed holds at most 5,000 activities, and that ceiling is the same whether you use window polling (bounded by `created_at.gte` and `created_at.lt`) or cursor-driven reads (passing a cursor from an earlier response).

```bash
curl --fail-with-body -sS -G \
  "https://api.anthropic.com/v1/compliance/activities" \
  -H "x-api-key: $ANTHROPIC_COMPLIANCE_ACCESS_KEY" \
  -H "anthropic-version: 2026-10-21" \
  --data-urlencode "limit=5000"
```

A full-size page may still leave results unread. Check `has_more` in the response and keep paging until it is `false`.